If a firm associate finishes setup without stating the fact their case turns on (the pivot fact) or sharing an earlier brief in house style (the seed brief), Claude must say which one is absent before it writes the practice profile. These two inputs are described as load-bearing, so they get a second verification whenever the role is `firm-associate`. The rule comes from the `/cold-start-interview` skill in the litigation-legal plugin of Anthropic's claude-for-legal repository.